**Only two of the MCP tunnel artifacts passed my cosign check. Can I go ahead and deploy anyway?**

No. A Claude Enterprise MCP tunnel release has three signed artifacts: the Helm chart, the `tunnel-gateway` image, and the `tunnel-client` image. Every one of them must pass cosign verification of its signature and provenance. With fewer than three verified, don't deploy the release, and find the fix for the failed verification first.

Once all three pass, deploy by exactly the digests that you verified. If your deployment pulls from a private registry, copy the release into that registry.